The workpaper template of the sox-testing skill in Anthropic's Finance & Accounting plugin offers five conclusions for a tested SOX control. Effective means the control operated effectively with no exceptions. Effective with exceptions means it operated effectively and the exceptions are isolated. Deficiency means it did not operate effectively. Significant Deficiency means the deficiency is more than inconsequential. Material Weakness means there is a reasonable possibility of a material misstatement not being prevented or detected.